**Sealed Safety Data: contents and destination**

Sealed Safety Data consists of prompts, responses and model reasoning, encrypted in Anthropic's format. In a Claude Platform workspace with Enterprise Frontier Safeguards (beta), the **Sealed Safety Data storage** setting in the Claude Console decides where Anthropic sends it. Pointing the setting at your own bucket controls the location only. Your team still can't read the data there.